**Request body for Create a Memory on Google Cloud (Anthropic managed)**

*The URL is so different on Google Cloud that I'm wondering whether the JSON changes too. What do I actually put in the body when I save a new memory?*

The body is the same as on the direct Claude API. The beta Create a Memory endpoint takes two fields:

```json
{"content": "content", "path": "/P"}
```

`content` holds the memory's UTF-8 text, up to 100 kB (102,400 bytes), and `""` creates an empty memory. `path` says where the memory lives in the memory store, for example `/projects/foo/notes.md`. A path starts with `/`, is case-sensitive, has 1 to 20 segments and is at most 1,024 bytes long. Your Google Cloud project and workspace ID belong in the URL, so the JSON doesn't include them.